**Adding web search and data extraction to Claude**

A Claude user who wants to search the web and extract data from it can find a plugin for that purpose in the Claude marketplace. The plugin is called Firecrawl, and the marketplace sums it up in five words: "Search and extract web data." It can be added to Claude from its marketplace page, where the link is labeled "Add to Claude" and opens in a new tab.